A coordinator for an international choir festival runs planning calls on Zoom through a Windows app and wants the Spanish-speaking directors to read the English discussion in their own language. The developer chose Spanish in the code, yet no translated text shows up.

One thing to check lies outside the code. The Windows Meeting SDK captions guide in the Zoom plugin (anthropics/knowledge-work-plugins) lists it first among its common pitfalls: multi-language transcription must be enabled in the meeting settings for translation to work. Picking Spanish with `SetTranslationLanguage(7)` does not remove that requirement.

The developer can confirm the state with the guide's feature check on the `IClosedCaptionController`, stored in `g_captionController`:

```cpp
std::cout << "Multi-language transcription: " 
          << g_captionController->IsMultiLanguageTranscriptionEnabled() << std::endl;
```

If it reports that the feature is off, multi-language transcription has to be turned on in the meeting settings.